**To count active developers, can I just count the records that the Claude Code Analytics API returns for a day?**

That count can be wrong for two reasons. The API reports data per actor, and an actor is either a user or an API key, so not every actor is a person. In addition, one actor can have several records on the same day: each distinct combination of `terminal_type`, `customer_type`, `subscription_type` and `is_remote` values gets its own record. Someone who works in `vscode` in the morning and `tmux` in the afternoon has two different `terminal_type` values and so appears more than once. Group the records by actor, and add up an actor's records to get its daily totals.